Seeing decrypt permissions granted to an outside party, an engineer at a fitness-coaching app drafts an extra rule so that the key behind their Claude storage bucket can be used only for bucket operations.

The Enterprise Frontier Safeguards (EFS) CloudFormation template for a customer-held Amazon S3 bucket already sets that limit. The ingest and maintenance roles hold `kms:GenerateDataKey` and `kms:Decrypt`, the read role holds `kms:Decrypt`, and each of those grants carries this condition:

```yaml
Condition:
  StringEquals:
    kms:ViaService: {"Fn::Sub": "s3.${AWS::Region}.${AWS::URLSuffix}"}
```

The three roles, which Anthropic assumes to write, read and maintain retained data, can therefore use the bucket's KMS key only through Amazon S3. The media erasure role, which lists and permanently deletes versions under `media/`, has no KMS grant at all. The engineer should drop the draft, since the template says not to edit the key's policy, the roles or their policies after deploying.